# Briefing: Authentication Timeouts in Zoom Meeting SDK Apps on Windows

**Symptom.** The app keeps printing "Still waiting...", then reports "ERROR: Authentication timeout after 30 seconds". The SDK callback that delivers the authentication result, `onAuthenticationReturn()`, never fires.

**Cause.** The troubleshooting checklist in the Zoom plugin, part of Anthropic's knowledge-work-plugins repository, marks this problem as critical. It attributes the timeout, 99% of the time, to a missing Windows message loop rather than to the JWT (JSON Web Token). A message loop is code that repeatedly retrieves pending Windows messages and dispatches them.

**Fix.** The checklist calls for a `PeekMessage()` loop in two places: during the wait for authentication and in the main event loop. `PeekMessage()` should be given the `PM_REMOVE` flag, and each message should be passed to both `TranslateMessage()` and `DispatchMessage()`.

**Confirming the diagnosis.** The checklist offers a minimal loop as a quick test:

```cpp
while (!g_authenticated) {
    MSG msg;
    while (PeekMessage(&msg, NULL, 0, 0, PM_REMOVE)) {
        TranslateMessage(&msg);
        DispatchMessage(&msg);
    }
    std::this_thread::sleep_for(std::chrono::milliseconds(100));
}
```

The outer loop runs until `g_authenticated` becomes true. On each pass, the inner loop handles the messages that `PeekMessage()` returns, and the thread then sleeps for 100 milliseconds. If `onAuthenticationReturn()` suddenly fires once this code is added, the message loop is confirmed as the cause.